The Zoom Cobrowse SDK lets more than one agent take part in a session: up to 5 agents can join a single customer session. It also handles page refreshes on the customer side. If the customer reloads the page, the session attempts to reconnect automatically within a 2-minute window. Both figures come from the common questions in the Zoom plugin's get-started guide (anthropics/knowledge-work-plugins).